**Questions and answers: limits the review-reputation skill reports to owners**

These answers describe what the review-reputation skill in Anthropic's Small Business plugin instructs Claude to do when data is missing, empty or out of the owner's control.

**Why might PayPal be absent from a report?**
The skill's gotchas file says PayPal's disputes API throttles aggressively when a date window contains many disputes. Retrying 3× with no feedback leaves the user watching a spinner for 30+ seconds before an error. Claude is therefore told to drop PayPal at the first rate-limit error, write `PayPal: rate-limited — not included` in the Sources section, and proceed with the remaining connectors. It should also mention that the user can try again with a narrower date window.

**Does a HubSpot result of 0 tickets mean something broke?**
Not by itself. Test portals and new accounts legitimately have 0 tickets, so Claude is told not to treat the result as an error. A warning in that case creates noise and erodes trust.

**What does "Yelp (web, partial)" mean?**
The label marks reviews scraped from a public page that shows only the most recent ones. Such pages paginate, truncate and reorder, so an owner reading an unlabeled count could conclude there are no new complaints when three sit on page two. The skill has Claude request an export one time, and says this costs the owner two minutes and fixes all later runs.

**Will a review that breaks platform rules be taken down?**
Claude is told not to promise that. It explains the removal path honestly, including that most requests are declined.